**The usage instructions in demonstration_context**

`<demonstration_context>` is the sample prompt block that accompanies a recorded workflow in Anthropic's May 13, 2026 article "Best practices for computer and browser use with Claude". It closes with five instructions to Claude on using the demonstration. The blue highlights it mentions are circles added to recorded screenshots where the user clicked.

```
HOW TO USE THIS DEMONSTRATION:
1. Review all steps and screenshots to understand the complete workflow
2. Take your own screenshot to see the CURRENT page state
3. The blue highlights show which element to interact with — find it in your current view
4. Follow the same sequence of actions, adapting to any differences
5. If the UI has changed significantly, use judgment to find equivalent elements
```